Scientists who have only a few free minutes at a time, and who prefer learning by doing, are suited to a format in which no lesson runs shorter than 2 minutes or longer than 7. The majority of the lessons, though not all, have the learner working directly in Claude on a practical exercise. That is how Claude Academy's beta course AI Fluency for Scientists is organized.